Diego is adding an embedded meeting to a React app for a bicycle co-op. He wonders whether the meeting client belongs inside his component body and which options it needs.

The Zoom plugin's zoom-meeting-sdk-web skill says that in Component View, the embeddable option of the Zoom Meeting SDK for Web, the client is created once, not on every render. The quick start then awaits `init()` and `join()` inside a try/catch:

```javascript
const client = ZoomMtgEmbedded.createClient();

async function startMeeting() {
  try {
    await client.init({
      zoomAppRoot: document.getElementById('meetingSDKElement'),
      language: 'en-US',
      debug: true,
      patchJsMedia: true,
      leaveOnPageUnload: true,
    });
    await client.join({
      signature: signature,
      sdkKey: SDK_KEY,
      meetingNumber: '1234567890',
      userName: 'User Name',
      password: 'meeting-password',
    });
  } catch (error) {
    console.error('Failed to join:', error);
  }
}
```

`zoomAppRoot` is the container element, `debug: true` enables debug logging, and `password` is lowercase.